**A staff handbook pasted into every request**

An HR chatbot built on the Claude API includes the entire employee handbook in each prompt, although a typical question touches only the section on holidays or the one on expenses.

A large reference document like this can move behind a tool or skill, so that the model retrieves sections on demand and the rest never enters the context. The developer exposes the handbook through a section-lookup tool and removes it from the prompt.

Two conditions argue for leaving it inline. If most calls consult most of the handbook anyway, keeping it is reasonable, because a document in the cached prefix (the leading part of the prompt reused through prompt caching) is cheap. The move is also wrong when the project's eval shows misses on cases that hinge on rules the model now has to go looking for.